While reviewing a pull request for a Model Context Protocol (MCP) server, Hannah notices that a contributor set a field in a model-completion request to `"allServers"`. She remembers a note discouraging that value but is unsure how firm it was.

The field is `includeContext`. Its values `"thisServer"` and `"allServers"` had been soft-deprecated since protocol version `2025-11-25`, and MCP specification revision 2026-07-28 reclassified both as Deprecated (SEP-2596). They will be removed no later than the Sampling feature itself, which the same revision also deprecated.

Hannah asks the contributor to do one of two things. The first is to omit `includeContext` entirely. The second is to keep the field with the value `"none"`:

```json
"includeContext": "none"
```

She also searches the codebase for `"thisServer"`, since the same change applies to it.